Enterprise Frontier Safeguards (EFS) and Enterprise Data Controls are the two sets of terms whose acceptance turns on the Compliance API for an organization. This changes setup for a linked Claude Console organization, meaning a Console organization that sits under a Claude Enterprise parent organization. If it has accepted these terms, it skips the standard steps for setting up the Compliance API.